**The scope of a re-review in Claude Code Review**

Code Review is a managed service that a Claude organization turns on for a set of GitHub repositories. Claude reviews pull requests there and posts inline comments, a summary in the review body, and a check run named **Claude Code Review**. Each finding has one of three severities: Important (🔴, a bug to fix before merging), Nit (🟡, a minor issue worth fixing) or Pre-existing (🟣, a bug that was in the codebase before the pull request).

A pull request is often reviewed more than once, and the later passes do not all have the same scope. When a later review starts on its own, for example because of a push, it concentrates on what changed since the last review. It also posts fewer nits and pre-existing findings. A short list of comments on such a review therefore doesn't show that Claude found nothing else.

The review body tells you when findings were withheld, through a sentence that counts them. The ending of that sentence identifies the category:

| Sentence ends with | What it counts |
| :- | :- |
| "outside the scope of this re-review and not posted" | Findings on code that hasn't changed since the last review |
| "found and not posted" | Nits and pre-existing findings |

To have those kinds of findings reported, post this as a new top-level comment on the open pull request:

```text
@claude review
```

The requested review covers the whole pull request again, so it reports findings on unchanged code along with nits and pre-existing bugs. The command takes effect only if you have write, maintain, or admin permission on the repository.